**`srt-proxy`: questions and answers**

*Who decides which requests `srt-proxy` forwards?*
Not the proxy. This standalone HTTP proxy, part of Anthropic's Sandbox Runtime, contains no policy. The embedding host runs a second process, the decider, which rules on every request before it is forwarded, and only allowed requests go out.

*How is it packaged?*
There are two builds:

```sh
bun run build:srt-proxy
bun run build:srt-proxy-node
```

The first yields one compiled executable that does not autoload `.env`, `bunfig.toml`, `tsconfig.json` or `package.json`. The second yields a Node bundle in a single file.

*Does `--version` validate the rest of a command line?*
No. Placed anywhere among the arguments of `srt-proxy`, it is the only thing acted on. No other flag is read or checked, no descriptor gets opened and nothing gets bound. The output is a single stdout line, `srt-proxy <version>`, and the exit code is 0. Typing `srt proxy --version` gives the bare version instead, because `srt` itself responds.

*Can allowed requests be sent through another proxy?*
Yes. With `--parent-proxy <url>`, where the URL is `http://` or `https://`, each allowed request passes through that parent and none is sent directly. A bearer token for the parent can be supplied with `--parent-proxy-token-file <path>`. The path must point to a regular file, and the parent must in that case be `https://` or on loopback.

*When is a credential sent as HTTP Basic rather than as a bearer token?*
When its class is named in `--basic-credential-class <names...>`. The value for such a class is the base64 of `user:password`. All remaining classes go as bearer tokens, apart from `github` to `github.com`.